`rbac_group_not_found` is returned in `error.details.error_code`, with HTTP status 404, by the Set RBAC Group Claude Code Managed Settings endpoint of the Claude API. It means that the RBAC Group named by the `rbac_group_id` path parameter is not one of the organization's groups. The endpoint belongs to the Claude Code Managed Settings API, which is in beta for Claude Enterprise organizations only, and valid group IDs come from the RBAC Groups API.